# Worked example: one Claude Code session under `forceHotReloadPrompt`

In Claude Code's bypass mode, and in auto mode while its classifier runs, the mods that Claude writes load with nobody asked, so on a managed machine model-written code would run unasked. The `forceHotReloadPrompt` option of the built-in `sec-default` mod adds a question about the session's dev-mods folder, `dev-mods/<session id>` under the config home, in any mode. Suppose an administrator has turned it on.

1. **A plugin in the folder loads during a bypass session.** The `sec-default` question is the only one, as it would be in auto while the classifier runs. In default, acceptEdits or plan, the engine would first ask about the folder, and the plugin's question, which names the organization, would follow.
2. **The person picks `Turn them on`.** The folder's mods load in that session. `Not now` would have refused them. Either answer stands for the process, so a reload on each edit asks nothing.
3. **The yes is saved** in the plugin's `$.store` under the folder, or, on a cloud session's own machine, in a file beside the plugins' stores. Only a yes is kept. It covers later edits and later mods in that folder.
4. **The session is resumed.** It keeps its id, so no question appears.
5. **The session is forked.** The fork has its own id and a folder that no yes covers.
6. **A `claude -p` run loads such a mod.** Nobody can answer, so it is refused with `nobody answered the question about it (forceHotReloadPrompt); <plugin> was not loaded`, and nothing is kept. A rejected or dismissed question, a failed hook or an unbound session ends the same way, though after a start's first load the engine judges the plugin again once a session is bound, and then asks.

Setting or clearing the option mid-session takes effect at the next load that judges the plugin.